Claude for Outlook, the Claude add-in for the Outlook inbox and calendar, handles three mail tasks that Anthropic names in its Claude changelog. It can triage unread mail, it can summarize long threads, and it can draft replies. The replies are written in the user's own voice on one condition: the user has to let Claude learn that voice.